**Q: Our users keep typing their own instructions for the same job, like reformatting a document, and I'd like to give them a well-written version instead. Does MCP have anything for that?**

It does: prompts. In the Model Context Protocol (MCP), a prompt provides pre-crafted, high-quality instructions for a common workflow, and document formatting is a typical case. You build the prompt into an MCP server, which exposes it alongside tools and resources, and an MCP client consumes it. Prompts are the user-controlled primitive, unlike tools (model-controlled) and resources (app-controlled). For a task that recurs, a prompt supplies pre-built instructions so users aren't writing them from nothing.